**Turning walkthrough notes into a narrative, matrix and flowchart**

A finance team that has walkthrough notes for a process and needs them written up as controls documentation can hand the drafting to Claude. The notes go in, and a process narrative, a risk and control matrix (RCM) and a flowchart come out as drafts to review. The work runs in Claude Cowork, where this finance use case is called SOX and controls documentation and carries a time estimate of 10 minutes.